### Fastest correct way to bring Compose down

*Archive confirmed by our Owner. Compromised MCP tunnel, Claude Enterprise, Docker Compose. Command?*

Run this in the install's deployment directory:

```bash
docker compose down -t 0
```

If other projects come from that same directory (`docker compose ls -a` shows them), stop each one by name:

```bash
docker compose -p <name> down -t 0
```

These commands cut open calls. Your timing is right: they belong immediately after the Owner's archive and never before it, because stopping first could leave an attacker's tunnel client as the only one connected. If you haven't yet copied the saved log files to a safe system, do it once the stack is down.